A developer searching for a way to edit an existing comment, assignee or collaborator on a Zoom task will find no such operation listed; those resources, which sit below `/tasks/items/{taskId}`, can only be fetched with GET, added with POST and removed with DELETE. The single update call listed is `PATCH /tasks/items/{taskId}`, which changes fields of the task. This is the pattern in the Zoom Tasks API inventory of the partner-built Zoom plugin for Claude.